# Code review: a Resumable Messages resume step in Python

Resumable Messages is the Claude API beta that continues a paused assistant turn with a resumption token. A submitted patch handled the paused response, `paused`, as follows:

```python
token = paused.stop_details.resumption.token
messages.append({"role": "assistant",
                 "content": paused.content + paused.incomplete_content})
```

**The token is assumed.** A response does not always carry one. The code should read `resumption` only when `stop_details.type` is `"max_tokens"`, `"server_timeout"` or `"pause_turn"`, and proceed only if its type is `"available"`.

**Unfinished output is echoed back.** Items in `incomplete_content`, such as `incomplete_text`, are for information only. They do not belong in `messages`. A completed block arrives with all of its output from every request, so no stitching is needed.

**An assistant message is always appended.** When the paused turn has no complete block, `messages` should stay untouched.

The corrected version resumes once:

```python
resumption = None
if details := paused.stop_details:
    match details.type:
        case "max_tokens" | "server_timeout" | "pause_turn":
            resumption = details.resumption

if resumption and resumption.type == "available":
    if paused.content:
        messages.append({"role": "assistant", "content": paused.content})

    with client.beta.messages.stream(
        model="claude-opus-5-6",
        max_tokens=32768,
        messages=messages,
        resumption={"type": "enabled", "token": resumption.token},
        betas=["resumption-2026-10-08"],
    ) as stream:
        resumed = stream.get_final_message()
```

If this step later becomes a loop, the `append` call should not create a second assistant message. All responses of the turn add their blocks to the same one.